A savings ranking in Claude API cost optimization orders candidate levers (changes that cut spend) by how much each is expected to save. It settles two questions: which levers get tried at all, and where the eval budget is spent. The order of application is a separate matter and is fixed. Free wins such as prompt caching and token hygiene come first because they lower cost without lowering output quality. Effort and budgets follow, and model choice is applied last.